**Pause, unpause, archive and manual run for Managed Agents deployments**

The lifecycle actions on a Claude Managed Agents scheduled deployment work as follows. Pause suppresses future triggers and sets `paused_reason`; sessions already running continue, and manual runs remain allowed. Unpause resumes from the next occurrence and does not backfill what was missed. Archive is terminal. A manual run fires immediately, which makes it a way to test a deployment before committing to its schedule:

```
POST /v1/deployments/:id/run
```